Before relying on a weather add-on inside Claude, a dispatcher for a long-haul trucking firm has two questions. Where do the numbers come from, and will it cover the small towns along his routes?

The marketplace listing for the Tomorrow.io Weather MCP App addresses both. According to the listing, the app is powered by Tomorrow.io's global weather intelligence platform, every one of its widgets uses real-time data, and each works for any location the user names. On that claim, the dispatcher can name a small town just as he would a large city. The listing also describes the form of the answer: a live, at-a-glance widget instead of a wall of text. For someone checking conditions between calls with drivers, that means reading a visual display inside the Claude conversation instead of a long paragraph.